**Q: After our latest MCP SDK release, clients connect fine and exchange messages, but nobody can use prompts at all. Does that count as "core functionality" for `P0`, or is that term just for connection failures?**

It counts. For the critical `P0` priority label in Model Context Protocol (MCP) SDK repositories, a core functionality failure is one that prevents basic MCP operations, and those operations are:

- connection establishment
- message exchange
- use of the core primitives: tools, resources and prompts

Prompts are one of the three core primitives, so a failure that prevents their use fits the definition even while connections work. The other route to `P0` is a security vulnerability with a CVSS score of 7.0 or higher. Once the label is on, a Tier 1 SDK has 7 days to resolve the issue and a Tier 2 SDK has two weeks.